**Q: Can I clear what Claude Tag has recorded for just one Slack channel without touching the rest of the workspace?**

Yes, by removing that channel's scope, which is its entry in Claude Tag with its own instructions and access. An Owner opens the channel from the **Channels** tab under **Claude's access** at `claude.ai/admin-settings/claude-tag`, then selects **Remove this scope** in the page's **⋯** menu, if the menu lists it.

This deletes the channel's data recorded so far: its sessions and transcripts, memory, routines, and published artifacts. The Slack channel is unchanged, and Claude stays in it. Where the workspace's setting, or the **Slack** page's setting it falls back on, is on, Claude starts fresh when tagged again. To stop it too, first run `/remove @Claude`.